A Claude Cowork skill, a reusable playbook that teaches Claude a specific kind of work, is fastest to build with Claude itself. The user starts a new conversation, selects Cowork if that option appears, and says something like:

```
I want to build a skill for [the recurring process you're tired of re-explaining]. Walk me through what you need to know.
```

The bracketed text is replaced with the user's own process.